**A 400 error on a custom tool result**

A 400 error is what a client receives if it reports the result of a custom tool call that still needs confirmation. This is the only ordering exception for answers in a Claude Managed Agents (beta) session with async tools. Otherwise, results and confirmations can go out in whatever order suits the client, even while the session's state is `running`. To avoid the error on such a call, send `user.tool_confirmation` first and `user.custom_tool_result` second.